A tolerance quoted from the meeting-intelligence tool or CRM cannot be used to decide whether a household is within or outside its reference; it serves only as context. It is one of seven permitted ways to label what a drift analysis measures against. The other six are a dated investment policy statement (IPS), an assigned model, advisor-supplied target bands (no IPS on file), an advisor-selected illustrative model (not a client IPS), a stated numeric tolerance and "no stated reference on file". Whichever applies, each figure repeats it exactly. The drift-analysis template of the portfolio-rebalance-review skill in Anthropic's Claude for Financial Advisors sets this list.